**Q: Who's the iubenda Claude plugin aimed at, and which laws? GDPR only?**

It goes beyond GDPR. The Claude marketplace listing for "iubenda: Privacy policy & cookie banner" says the plugin is built for founders, agencies, and developers who need to meet the requirements of:

- the General Data Protection Regulation (GDPR)
- the EU ePrivacy Directive
- the California Consumer Privacy Act (CCPA) and other US state privacy laws
- privacy rules across markets

GDPR and CCPA are the two named in the plugin's headline, while the fuller description adds the ePrivacy Directive, the other US state laws, and rules across markets.